On Friday afternoon, Olu had Claude confirm which of another scanner's alerts were real. It offered to write fixes, but he wanted to pull his teammates' latest work first and come back to the offer afterwards.

The order matters in the Claude Security plugin for Claude Code. At the end of Vulnerability Triage, the check of an existing findings list against your code, the plugin offers to turn the report's valid findings into patches. Accepting that offer is how you get them. If Olu commits, pulls, or switches branches first, he has to start a new triage, for example with `/claude-security triage results.sarif`.

So he either accepts now, or pulls and triages again. For patches, nothing but the list itself should be uncommitted or untracked when the triage starts. After the patch job he runs `git status`, since an agent can edit his files by mistake. Patches aren't applied automatically.